To have Claude call WebFetch itself in Claude Code instead of delegating to the `web-fetch` subagent, deny the subagent in a settings file. Managed settings make the change organization-wide, and they are the place an administrator must put it when `allowManagedPermissionRulesOnly` is set, because the rule is then ignored in a user's own files. Afterward, fetch a page in a new session and verify that markers like the terminal prompt title `Fetch · from the web-fetch agent` are gone. The rule is:

```json
{
  "permissions": {
    "deny": ["Agent(web-fetch)"]
  }
}
```